Two signals seem to conflict in a warehouse-layout planner built on cooperating agents. One thread has stopped for lack of funds, yet the run as a whole says that it is waiting on the user. The developer's handler ignores the request, assuming that nothing can be sent any more.

In a multiagent Claude Managed Agents session, a pending tool ask outranks the budget cap. With one thread at `requires_action` and another at `budget_reached`, the session level reports `requires_action`.

The handler should answer the ask as usual, for example with `user.tool_confirmation` or `user.custom_tool_result`. Both are settle events, which resolve work already in progress, and the budget does not block them. A session-level `requires_action` therefore does not show that the shared budget has room left. The thread paused at the cap resumes only once the budget is changed or removed.